**Running `claude purge` step by step**

`claude purge` (Claude Code v2.1.288 or later) needs preparation. Sign in to the computer as the developer whose data is being removed, quit Claude Desktop completely, and exit every Claude Code session running in a terminal or editor. A session left open in a terminal saves new prompts after the purge. Then run both commands in each environment the developer uses, such as Windows and WSL:

```bash
claude daemon stop --any
claude purge --all --yes
```

The first stops background sessions. Dropping `--yes` from the second shows the deletion plan and asks for confirmation.